**First-party pricing and its limits in eval estimates**

First-party Claude pricing gives the per-token prices for apps that use Claude first-party, and it is the right input to an eval cost estimate only for those apps. When the app runs on Bedrock, Vertex or another provider, the measured tokens are multiplied by the prices on that provider's rate card. The rule is that the per-token prices always match the provider that the app runs on.